The Zoom Calendar API inventory in the partner-built Zoom plugin (GitHub repository anthropics/knowledge-work-plugins) covers 28 endpoint operations, spread over 16 path templates and grouped under 7 tags. The tags and their operation counts are acl with 5, calendar list with 5, calendars with 4, colors with 1, events with 9, freebusy with 1 and settings with 3.